**Questions and answers: when meeting data is thin in `/pre-meeting`**

These answers describe how the `/pre-meeting` skill in Anthropic's Claude for Financial Advisors plugin handles gaps in meeting data while building a client review prep document.

*What happens if Zocks has nothing on the household?*
Claude turns to whatever the CRM has logged from prior meetings. The skill notes that a connected tool returning no contact or meetings is the common case, more so than a missing connector. Only when neither the meeting-intelligence tool nor the CRM notes are available does Claude fall back to a manual paste or upload.

*When Zocks does have data, is the transcript read first?*
No. AI results and summaries come first, and the raw transcript is used only when the client's exact words are needed.

*The CRM task list is empty. Can Relationship Signals still be filled?*
Yes. That part of the prep doc never draws on structured task or action-item fields. It uses the meeting-intelligence tool's AI results, summaries and insights first, then CRM freeform notes. The skill observes that a CRM with no tasks can still hold a rich notes field, and that task fields record what's due and are kept inconsistently across RIAs.

*Must both systems respond?*
One is enough. If both are unavailable, Relationship Signals stays in the document, marked under the skill's Connector Placeholder Convention as "— pending [meeting-intelligence tool / CRM notes]".

*Can Claude add a plausible signal to fill the space?*
No. Every signal needs a citation, either a meeting date (with meeting ID if returned) or a CRM field name such as "per CRM notes field", and an unsupported signal is left out.